The connector toggle in a Claude conversation is not a disconnect control. When it's turned off, the connector stays connected: Claude remains signed in to the outside service on the user's account, and the toggle can be turned on again later. Signing Claude out of the service entirely takes a different action, which is disconnecting the connector. A connector is the link between Claude and an outside app or service.